Try first and recover on failure: that pattern replaces any clock-watching when an agent resumes after a pause. The agent sends its new messages with the previous response `id` to the Claude Messages API. If the server still has the conversation, the turn proceeds. If the answer is `thread_not_found`, the agent resends the entire conversation in a create request and carries on from the new `id`. A timer is not needed for message threads, a beta feature that is best-effort and short-lived.